Taking part in the Cyber Verification Program doesn't stop an organization from using Enterprise Frontier Safeguards (EFS, in beta) on Claude Platform, since the two can be combined. Some other Anthropic access programs do conflict with EFS, which is why the account team or Anthropic support should be told which ones your organizations use. Having HIPAA readiness turned on rules an organization out of EFS.